**A delayed upload landed after the Safety Case was already closed**

*Q: A retry queue on our side got stuck and only pushed our response JSON after the case showed closed. Will Anthropic notice the new file and pick the case back up?*

It won't. In Enterprise Frontier Safeguards (beta), a Safety Case is Anthropic's request that your team investigate a set of messages, and closing one is permanent. A closed Safety Case doesn't reopen, and Anthropic ignores any response file written to `review-responses/` after the close, so the late upload has no effect.

Before your queue writes a response, have it read `status.type` in the Safety Case file under `review-cases/`. If the value is `closed`, skip the write, because nothing sent at that point counts.